**`bedrock::ClientBuilder` in the Rust SDK**

`bedrock::ClientBuilder`, from `anthropic::platforms::bedrock`, builds the Rust client for Claude on Amazon Bedrock (`bedrock-runtime`) through `from_env().region("us-west-2").build()?`. Models numbered 4.6 or lower require one more builder step, `.default_header("anthropic-version", "bedrock-2023-05-31")`. That requirement applies to `global.` model IDs and to regional (CRIS) IDs such as the `us.` Claude Opus 4.6 ID below.

```rust
use anthropic::{
    platforms::bedrock,
    types::messages::{MessageCreateParams, MessageParam},
};

#[tokio::main]
async fn main() -> anthropic::Result<()> {
    let client = bedrock::ClientBuilder::from_env()
        .region("us-west-2")
        .default_header("anthropic-version", "bedrock-2023-05-31")
        .build()?;

    let params = MessageCreateParams::builder()
        .model("us.anthropic.claude-opus-4-6-v1")
        .max_tokens(256)
        .messages([MessageParam::user("Hello, world")])
        .build();
    let message = client.messages().create(params).await?;
    Ok(())
}
```